**Where did that bash command actually execute?**

*The agent on my self-hosted Claude Managed Agents Compose stack happily runs shell commands, which makes me wonder whether they hit my laptop directly. Is there a ten-second test?*

Ask the agent which host it is on. In the session's chat, send this message:

```text
Run `hostname` with the bash tool and tell me the output.
```

On the Docker Compose stack, the hostname in the reply starts with `cma-sandbox-`. That is the name of the sandbox container that ran the command, so it confirms that the tool call ran in a sandbox and not on your machine. The sandbox containers do still run on your Docker host, so this development stack belongs on a machine that holds nothing you need to protect.